Birth years 1951-1959 map to a required minimum distribution (RMD) age of 73, birth years from 1960 onward map to 75, and anyone born before 1951 is treated as having reached the age already. These brackets are a fallback that applies only when the CRM supplies no RMD age of its own; a CRM value takes precedence. The rule comes from the `/pre-meeting` skill in Claude for Financial Advisors, the Anthropic plugin, which uses it as an age milestone trigger.